Anyone who works across multiple Claude Platform workspaces from the Anthropic CLI (`ant`) needs a separate saved login for each of them. The reason lies in how interactive tokens are scoped: each is tied to a single organization and to no more than one workspace, and the Claude API returns only what belongs to that workspace. These per-workspace logins are called named profiles, and they come from running `ant auth login` with `--profile <name>` once per workspace.